Adaeze has just joined a travel agency as a junior sales agent. A colleague shows her how the team answers WhatsApp customers from Claude, and she has two questions. Whose access applies when she acts on a chat this way? And is a reply only practice text, or does it go out for real?

The team uses Business API Inbox for WhatsApp, a plugin made by IniTech Software (TimelinesAI), and its Claude marketplace listing answers both. On access, it says: "Every action runs under your TimelinesAI permissions." When Adaeze replies, sends an approved template, or labels, assigns or closes a chat, her own TimelinesAI permissions apply.

On sending, the listing warns: "Messages are real, so check them before sending." Before a reply about a customer's trip goes out, Adaeze reads it through and checks it.